Who joined a Claude Enterprise organization most recently? The Claude Admin API answers this without any sorting on the caller's side, because its member list puts the newest additions first. A weekly onboarding report can read from the top of the list and stop once the `added_at` timestamps fall before the week in question. Access depends on an Enterprise Admin API key carrying the `read:members` scope. The endpoint to call is `GET /v1/organizations/users`, under `https://api.anthropic.com`. Its Python SDK form looks like this:

```python
import anthropic

client = anthropic.Anthropic()

for user in client.organization.users.list(limit=20):
    print(user.email)
```